# Troubleshooting: Claude Code refuses `claude rm`

**Symptom.** You run `claude rm <id>` to clear a background session in Claude Code, and the deletion is refused because of the session's worktree.

**Background.** `claude rm <id>` takes a session off the list. If Claude created a worktree for that session, the command removes the worktree too, provided it is safe to delete. The `<id>` is the session's short ID, which `claude --bg` prints at launch and which matches the session's directory name under `~/.claude/jobs/`. Background sessions belong to agent view (`claude agents`), a research-preview feature.

**Cause 1: unpushed commits.** The worktree holds commits that haven't been pushed anywhere. To try again and discard the worktree, use this form, which requires v2.1.260 or later:

```bash
claude rm <id> --discard-unpushed <commit>@<worktree-id>
```

**Cause 2: the worktree couldn't be removed.** Claude Code refused because it was unable to remove the worktree. This form, which requires v2.1.268 or later, tries the deletion again and removes the worktree directory anyway:

```bash
claude rm <id> --force-remove-worktree <worktree-id>
```

**Getting the arguments right.** In both cases, copy the command from the `claude rm` message that offers it instead of assembling `<commit>` and `<worktree-id>` yourself. The two flags answer different refusals, so use the one that the message gives you.

**Will the conversation be lost?** No. Removing a session leaves its transcript on your local machine, and you can still reach it through `claude --resume`.